A mobile game studio generates character dialogue with Claude and sees traffic spikes on launch days. Its backend developer has sketched a loop that tries one Google Cloud region after another. The studio doesn't mind where requests are processed and mainly wants them served.

The global endpoint of Claude Models on Google Cloud (Google managed) fits that goal. It sends requests to any region with available capacity, and it is the recommended one of the three endpoint types. It is meant for cases where maximum availability matters and data residency, meaning where data is handled geographically, is flexible.

In the Python SDK, the developer passes the region value `"global"`:

```python
from anthropic import AnthropicVertex

client = AnthropicVertex(project_id="MY_PROJECT_ID", region="global")
```

For cURL requests, the host is `aiplatform.googleapis.com`. On Claude 4.5 and later models, multi-region and regional endpoints cost 10 percent more than this global endpoint.